In its processor-side review of a customer's Data Processing Agreement, the `dpa-review` skill (privacy-legal plugin, Anthropic's claude-for-legal repository) flags two clauses that constrain operations. The first is a subprocessor approval right, or veto: the risk listed is "Can't add infrastructure without customer-by-customer approval". The second is an on-site audit on short notice, which the skill calls "Unworkable at scale". Claude's instruction in both cases is to apply the team's playbook position, on subprocessor changes for the veto and on audit rights for the audit clause.